After every test run, a recipe-scaling startup's staging setup is littered with leftovers: uploads, bulk jobs, trial users and agent runs. A developer has been removing them by hand and wants a nightly sweeper with exactly the rights it needs.

Claude Platform on AWS ties each route to an AWS IAM action in the `aws-external-anthropic` namespace. These `DELETE` routes map to `Delete` actions:

```text
/v1/files/{id}                                 DeleteFile
/v1/skills/{id}                                DeleteSkill
/v1/messages/batches/{id}                      DeleteBatchInference
/v1/user_profiles/{id}                         DeleteUserProfile
/v1/sessions/{id}                              DeleteSession
/v1/organizations/telemetry_destinations/{id}  DeleteAccountTelemetryDestination
```

The sweeper's policy names only the resource types it clears. If it also removes telemetry destinations, `DeleteAccountTelemetryDestination` is account-scoped: a workspace ARN has no effect on it, so that statement uses `Resource: "*"`. The pattern is not universal either, since some other `DELETE` routes use actions with different verbs.